# How to Manage Your Data's Role in Training on Claude Free, Pro or Max

These steps are for people on Anthropic's consumer plans, including those who use Claude Code from a Free, Pro or Max account.

1. **Decide whether to allow use of your chats and coding sessions.** Letting Anthropic use them to improve Claude is your choice. You can adjust your privacy settings at any time, so the decision can be revisited.

2. **Know what else counts as providing data.** The setting is one of four routes by which chats or coding sessions may be used to improve models. Two others also depend on your actions: explicitly providing materials, as with the thumbs up/down feedback button, and explicitly opting in to training in some other way, as by joining the Trusted Tester Program. The remaining route is a conversation being flagged for safety review.

3. **Consider what you put into the conversation.** Anthropic encourages its users not to use its products and services to process personal data.

4. **Read the Privacy Policy for your rights.** It covers personal data in general and Anthropic's training activities in particular. The rights include requesting a copy of your personal data, objecting to its processing, and requesting that it be deleted.

5. **Use the Trust Center and Privacy Policy to find out how to get in touch.** Both explain more and show how to contact Anthropic on a privacy topic. Anthropic makes every effort to respond to requests, with two cautions: the rights are limited, and the process for acting on requests that concern the training dataset is complex.